**The operator and the attendees**

Setting `PROJECT_NAME`, pushing the Docker image and filing the GitHub issues that trigger builds are the tasks of one role, called the operator. A second group, the attendees of demos, watches while an agent builds a real application live, as happened when the project was shown at re:Invent 2025. These are the two kinds of end users named for anthropics/riv2025-long-horizon-coding-agent-demo, a repository that is now archived.